To learn how long each payment processor takes to pay out, and how much that delay varies, a forecast can use settlement lag: the gap between a transaction's date and its payout date. The input is settlement history from PayPal, Stripe and Square, consisting of transaction date, amount and settlement date. Computing an average delay and a variance per processor this way is a step in the cash-flow-snapshot skill of Anthropic's Small Business plugin.